A high school economics teacher clones the Claude Skills Cookbook to try it over the weekend. The first notebook cell stops with `ValueError: ANTHROPIC_API_KEY not found`. Later, after she moves some code into her own script, she gets `Error: Skills feature requires beta header`.

The cookbook's troubleshooting guide covers both. The first error is fixed by copying the environment template and adding the key to it:

```bash
cp .env.example .env
# Edit .env and add your ANTHROPIC_API_KEY
```

The second is fixed by using the correct beta headers as shown in the notebooks. The notebooks set them automatically, so her own script has to set them itself. The cookbook shows them on the client:

```python
client = Anthropic(
    api_key="your-api-key",
    default_headers={
        "anthropic-beta": "code-execution-2025-08-25,files-api-2025-04-14,skills-2025-10-02"
    }
)
```

These headers enable code execution, the download of generated files, and the Skills feature itself.